# Three views of the same companies in the sector-overview skill

In Anthropic's anthropics/financial-services repository, the `sector-overview` skill of the market-researcher plugin examines a sector's companies at three levels.

| | Industry structure (Step 2) | Competitive landscape (Step 3) | Valuation context (Step 4) |
|---|---|---|---|
| Unit of analysis | The industry | The top 5-10 players | Sector multiples and deals |
| Share question | Fragmented or consolidated, by top 5 market share | Who is gaining or losing share, and why | Market position as a premium or discount driver |

**Structure** also maps the value chain to show where value accrues, identifies business model types (subscription, transaction, licensing, services) and names barriers to entry (capital, regulatory, technical, network effects).

**The competitive landscape** works company by company. A table records revenue, growth, EBITDA margin, market share and key differentiator, where EBITDA is earnings before interest, taxes, depreciation and amortization. Each firm's brief profile has a 2-3 sentence business description, its strategic positioning and moat (its defensible advantage), recent developments (earnings, M&A, product launches) and a valuation snapshot of P/E (price to earnings), EV/EBITDA and EV/Revenue, with EV meaning enterprise value. The step then asks how companies compete, on price, product, service or distribution, and what disruption risk new entrants or adjacent players pose.

**Valuation context** returns to the sector level. It reports trading multiples, both current and across their historical range, and explains premiums or discounts by growth, margins and market position. Recent M&A transaction multiples are included, along with a comparison between the sector and the broader market.